**Native messaging host location for Microsoft Edge**

`com.anthropic.claude_code_browser_extension.json`, the native messaging host configuration file for Claude Code's Chrome integration, has its own locations when the browser is Microsoft Edge:

```text
macOS:   ~/Library/Application Support/Microsoft Edge/NativeMessagingHosts/com.anthropic.claude_code_browser_extension.json
Linux:   ~/.config/microsoft-edge/NativeMessagingHosts/com.anthropic.claude_code_browser_extension.json
Windows: HKCU\Software\Microsoft\Edge\NativeMessagingHosts\
```

On Windows, the last line is a location in the Windows Registry rather than a folder. Checking that the configuration exists is the step to take if the Claude in Chrome extension still fails to connect after reconnecting and restarting.